**Is Code Review in Claude Code still a preview feature, or can my company use it for real now?**

It is no longer a preview. Anthropic announced on October 15, 2026 that Code Review, the Claude Code feature that reviews pull requests for bugs before they reach production, had moved out of research preview and reached general availability. The plans covered by that announcement are Claude Team and Claude Enterprise, so an organization on either of those plans is the audience Anthropic named. To start using it, an admin enables it in the Claude Code settings, installs the GitHub App and picks the repositories to review.